A chemistry homework helper already has its own request layer, and its author would rather handle declined questions there than hand the job to the platform. The helper calls Claude Opus 5.5 through the Claude API.

Writing your own retry on Claude Platform takes three steps. The code detects the refusal, sends the request to a second model, and then continues the conversation on that second model.

For the second step, set `model` to the fallback model's ID on your platform. A retry with no credit token can go to any model. A retry that redeems fallback credit needs a permitted fallback model, which for Claude Opus 5.5 means `claude-opus-5` or `claude-opus-4-8`. The second model validates the retry like any request, so check model-dependent fields such as `output_config.effort`.

For the third step, the helper remembers which model answered and sends the student's later questions there.